`managed-agents-2026-04-01` is the beta header for Claude Managed Agents. The product is in beta, and its file support, which covers uploading files and mounting them in a session's sandbox, carries beta status on four platforms: the Claude API, Amazon Bedrock, Claude Platform on AWS, and Claude Models on Google Cloud (Anthropic managed). None of the four lists this file support at any status other than beta.